Anthropic Sandbox Runtime (`srt`) lists four key capabilities. Network restrictions control which hosts or domains can be accessed over HTTP/HTTPS and other protocols. Filesystem restrictions control which files and directories can be read or written. Unix socket restrictions control access to local IPC (inter-process communication) sockets. Violation monitoring, described for macOS, taps into the system's sandbox violation log store to give real-time alerts.